Omar has inherited a Terraform project from a teammate who left. One container of agent memories looks dormant, and he wants to know whether it was retired, when that happened, and whether he can bring it back.

The `anthropic_beta_memory_store` resource in the Anthropic Terraform provider answers the first two questions through `archived_at`, a read-only String. It gives the time the memory store was archived, in RFC 3339 format, or `null` if the store hasn't been archived. A timestamp tells Omar both that the store was archived and when, while `null` means it never was.

On the third question, the answer is no: archiving a memory store can't be undone. Since `archived_at` is read-only, it also isn't something he can change in the configuration.